Setting the `otlpContentCapture` key to `[]` does not remove folder paths from Cowork's OpenTelemetry export. The locations of folders that a user connects to a task are treated as metadata, outside the reach of either content capture setting, and they arrive in the `workspace.host_paths` attribute. Team and Enterprise organizations whose folder names might be sensitive need to handle this on the receiving side, by having their telemetry backend redact or filter out `workspace.host_paths`.